A linked customer can run out of room to pay in more than one way: by reaching the cap on spend through your app, by reaching their organization's own monthly spend limit, or by holding no credit that can cover the request. The Linked billing beta reports all three alike. Requests billed to that customer are refused by the Claude API with `linked_organization_spend_limit_reached`, and the cost does not shift to you.